`src/scope.ts` is the single place where the Managed Agents MCP server (TypeScript), a quickstart in anthropics/claude-quickstarts, implements its allowlist check, the rule that limits callers to the agents named in `ALLOWED_AGENT_IDS`. The check is run by `src/tools.ts`, the file that registers the server's tools, using the scope each tool declares at registration. If a tool's declared scope doesn't match its schema, the tool throws when the server starts.